**Q: After the December 8, 2026 update, Claude Desktop requests through our gateway started failing. The gateway seems to reject a beta value that it hasn't seen before. What is it?**

Tool search is the probable cause. In third-party (3P) deployments, Claude Desktop v18.57950.1 (2026-12-08) turned tool search on by default on most gateways. With tool search, Claude loads connector tools only when it needs them.

Check the error that your gateway returns. If it refuses the new beta value with an error other than 400 or 422, requests fail. To keep tool search off, set `toolSearchEnabled` to `false`.